**Which fields does a participant object carry in the Zoom Video SDK for Web? I need to show mute, camera and sharing icons.**

The `Participant` interface covers all three. Here is the definition from the Zoom plugin for Claude:

```typescript
interface Participant {
  userId: number;           // Unique user ID
  displayName: string;      // Display name
  bVideoOn: boolean;        // Is video on
  muted: boolean;           // Is audio muted
  audio: '' | 'computer' | 'phone';  // Audio type
  sharerOn: boolean;        // Is sharing screen
  bShareAudioOn: boolean;   // Is sharing audio
  isHost: boolean;          // Is host
}
```

Read `muted` for the mute icon, `bVideoOn` for the camera, and `sharerOn` for screen sharing, with `bShareAudioOn` telling you whether audio is being shared. Note that `userId` is a number, and that `audio` is not a boolean: it holds the audio type as `''`, `'computer'` or `'phone'`. The `isHost` boolean marks the host.